**We're moving Claude Desktop from MDM to the Enterprise Admin Console. Does that mean our chats now go to Anthropic?**

The route for content doesn't change. In a Claude Desktop deployment managed with the Enterprise Admin Console, prompts, responses, and files go to your organization's inference provider, exactly as they do when you manage the app with MDM or a bootstrap server. How the conversation is handled from there depends on which provider you use.

Because the console is where you manage people and configuration, Anthropic holds your user list and the settings your administrators save. If you also turn on usage analytics, Anthropic holds the token and session counts that your users' apps report.